Adding a second GitHub App so that Claude can approve `claude[bot]` pull requests does not change which app reports the **Claude Approvals** check. The Claude GitHub App still does, so the required check's source stays as it is. The remaining step is to rerun the check on an open pull request that `claude[bot]` opened, for example by commenting `@claude approvals rerun`. Do this after installing and linking that second app, the Claude Approvals GitHub App.